The head of digital at a regional mobile carrier wants customers to get help by chatting inside the carrier's own app, and she needs that assistant to work with the systems her company already runs. She wonders whether anything from Anthropic is aimed at a business like hers.

Claude for commerce is the offering meant for this. According to its page on claude.com, it helps retail, travel, telecom, and entertainment companies build and deploy AI agents of two kinds: consumer agents, which face customers, and merchant agents, which are used internally for store operations. Anthropic says these agents live in the company's own app, connect to the company's own systems, and can be built and deployed in weeks. A carrier falls under telecom, one of the four named industries. To begin, her team would fork Anthropic's commerce agent repository and choose an agent type, an industry, and a way to build.